Sending a change for review, for a Sign in with Claude OAuth app (beta), depends on where the homepage lives: it has to be on a proven domain, one verified in the Claude Console through a DNS TXT record. Changes that start a review on a live app include a new name, logo, or homepage. A change consisting solely of removing the homepage or the logo is the exception and needs no proven domain. Removing the homepage's hostname still limits sign-in to test users.